**`CLAUDE_CODE_OPUS_4_6_FAST_MODE_OVERRIDE` and fast mode in Claude Code**

`CLAUDE_CODE_OPUS_4_6_FAST_MODE_OVERRIDE` pinned fast mode to Opus 4.6 when set to `1`:

```
CLAUDE_CODE_OPUS_4_6_FAST_MODE_OVERRIDE=1
```

It was offered in Claude Code 2.1.142 (May 14, 2026), the release that switched the default model for fast mode. Before that version the default was Opus 4.6, and with it the default became Opus 4.7.